**White or near-black labels on a colored chart fill**

Choosing between white and near-black text for a label inside a colored chart fill is a contrast question, and Claude Code gained guidance on it on October 22, 2026. Release 2.1.309 also allowed text contrast to be measured with APCA and added `apca(text, background)` to the palette validator scripts. WCAG 2 ratios stayed in use wherever AA conformance is required. All of this lives in the bundled dataviz skill.